**Q: I'm building a small web app where people describe an AWS EventBridge rule and Claude (on Amazon Bedrock) writes the JSON. Can I just put a copy button on whatever comes back?**

Not on the default response. According to the Claude Academy course "Claude with Amazon Bedrock", Claude typically answers a request like that with three pieces: a markdown header, the JSON inside a json code block, and an explanatory sentence at the end.

````markdown
# EventBridge Rule
```json
{
  "source": ["aws.ec2"],
  "detail-type": ["EC2 Instance State-change Notification"],
  "detail": {"state": ["running"]}
}
```
This rule captures EC2 instance state changes when instances start running or stop.
````

Copying all of that picks up the header, the fences and the sentence too. Your users would have to select the JSON portion by hand.